A podcast company generates long scripts on a model that predates Claude Opus 4.8 and Claude 5. The developer turns on continuation for long answers, and the request is accepted. Scripts still end mid-paragraph with no way to pick up. Acceptance is misleading here. On the Claude API, earlier models accept a request that enables Resumable Messages, meaning the `resumption-2026-10-08` beta header plus `"resumption": {"type": "enabled"}`. However, those models can pause only directly after a server tool call or result.

A script that is plain writing, with no server tools, never reaches such a point. To have a turn pause inside long text and return a resumption token, switch to a model that supports this beta feature on the Claude API: Claude Opus 4.8, or a Claude 5 or later model such as `claude-sonnet-5-6`.